Dreaming, a research preview feature of Claude Managed Agents announced on May 6, 2026, is an extension of memory. It takes two inputs, an agent's past sessions and its memory store (the memory that the agent has saved), and reviews them side by side to find patterns. Its output is a reorganized version of that memory.